Nadia administers the PCs at an architecture office and is about to roll out a newer version of a meeting app that her colleagues have used for a year. They share content in meetings every day, and she wants that to keep working after the update.

For a Windows app built on the Zoom Meeting SDK, an upgrade from an older version calls for a cleanup command. The deployment guide in the Zoom plugin, part of Anthropic's knowledge-work-plugins repository, says to run it with administrator privileges and before installing the new version:

```cmd
cptinstall.exe -uninstall
```

This ensures that users who had an older package can use the share function normally. The guide attributes a broken share function after an upgrade to old CPT components that are still registered. Nadia puts the command first in her rollout, then installs the new version.